A Claude Code session that began in your current directory and then crashed inside a worktree (a separate git checkout) under `.claude/worktrees/` can be picked up from that starting directory. This needs v2.1.359 or later and interactive mode, and the crashed session must be more recent than the one otherwise chosen. The usual selection is the latest session recorded under the launch directory. Both selections come from the `--continue` flag:

```bash
claude --continue
```